**Q: Quick way to tell whether my entity dedup worked?**

Count the connected components, meaning the groups of nodes linked to each other by edges. The Claude Cookbook knowledge graph guide does it in Python with one NetworkX call on the assembled graph `G`, an `nx.MultiDiGraph()`:

```python
print(f"Connected components: {nx.number_weakly_connected_components(G)}")
```

A single component means entity resolution, the merging of name variants into canonical nodes, did its job. Fragmented islands point to variants that should have merged but didn't. The guide's sample run used six Wikipedia summaries about the Apollo program, chosen because they mention overlapping entities, and resolved them with `claude-sonnet-5-5`. It produced 21 nodes, 44 edges and 1 connected component.